**Budget request: an eval for two pending preserved-thinking fixes**

To: engineering lead, travel-booking assistant (Claude API, Claude Sonnet 5.5)

Our assistant resends Claude's `thinking` blocks each turn. Claude Sonnet 5.5 has preserved thinking: each block's `signature` is tied to the `system` prompt, `tools` and messages before it, so an edit to earlier content invalidates the reasoning after that point. We are removing such edits with one diff per cause, and every diff carries one of three tags:

- *applied and measured*: break share (the fraction of conversations with a break) and first-break turn, before and after, plus an eval score where an eval exists
- *proposed*: the expected effect is written down
- *needs an eval*: the fix affects model behavior and no eval covers it (safety fixes are the exception)

Two diffs have the third tag, because they change what the model sees and we have no eval. I propose the minimal version.

**Data.** We take 20-30 real conversations from our capture and freeze the set, so that every run uses the same inputs.

**Scoring.** Each conversation gets one judgment, by the cheapest method that suits the workload. The candidates are a diff against golden outputs, a short rubric, or an automated checker. Our conversations end in a structured itinerary, so an automated checker costs the least for us.

**Runner.** It replays a single configuration and prints the pass rate next to the break share, which shows quality and preserved reasoning together.

**Spend.** The eval has three arms. I am asking you to approve them as one budget instead of arm by arm.